Three or four sentences is the length set for the summary that accompanies the headline at the start of the workshop's postmortem PDF. The report also needs action items, every one of them assigned both a priority and an owner team. These two content requirements come from postmortem-report, the skill that the SRE agent uses to write postmortems in the "Ship Your First Managed Agent" workshop in anthropics/cwc-workshops.